**Moving from Claude Console to Claude Enterprise: do I rewrite my invite automation against a new API?**

*It currently calls the Admin API member and invite endpoints for our Console organization.*

There is no new API to learn. User management for Claude Enterprise is part of the Admin API, and its member and invite endpoints are the same ones under `https://api.anthropic.com/v1/organizations/` that Claude Console organizations call.

A few things differ. A Claude Enterprise organization authenticates with an Enterprise Admin API key that has the matching scope (`read:members` for reads, `write:members` for writes), and the roles the API can assign are `user` and `managed`. You also gain group endpoints and read-only custom-role endpoints, which belong to the same API but exist only for Claude Enterprise organizations.